A minor league baseball club wants fans to see the full ticket cost up front, and wants staff to adjust prices without disturbing service fees. Its developer is hunting for working examples of fee handling.

Two vertical examples in Claude for commerce, an open-source blueprint for shopping and merchant agents on Claude, address fees. Each includes a customer storefront and a merchant portal over fictional data.

The entertainment example is the closer fit. Its storefront shows all-in fee disclosures, and its merchant portal makes fee-preserving price moves.

The telecom example handles fees differently and is worth a look too. Its storefront presents server-authored fee disclosures, while its merchant portal treats regulated fees as protected. Both examples are runnable reference code for the developer to fork and adapt to the club's real systems.